`depl_01xyz` is the ID in the example object returned when a Claude Managed Agents scheduled deployment (beta) is created with expression `"0 20 * * 5"` in `America/New_York`. Its three upcoming runs fall one week apart:

```json
{
  "id": "depl_01xyz",
  "status": "active",
  "paused_reason": null,
  "schedule": {
    "type": "cron",
    "expression": "0 20 * * 5",
    "timezone": "America/New_York",
    "last_run_at": null,
    "upcoming_runs_at": [
      "2026-05-09T00:00:00Z",
      "2026-05-16T00:00:00Z",
      "2026-05-23T00:00:00Z"
    ]
  }
}
```

The status is active, and both `paused_reason` and `last_run_at` are null.